Moving something built with Claude from prototype to production, without configuring infrastructure, is the use that Anthropic gives for one Claude Marketplace listing from November 4, 2026. Apps, sites and agents go out to a global edge network, and each change receives a preview URL. Audit logs, role-based access and single sign-on (SSO) come with it. That listing is Netlify Enterprise, from Netlify.